**The order of a protocol built on FDA-Clinical-Protocol-Template.md**

The clinical-trial-protocol skill in Anthropic's anthropics/healthcare repository ships with a clinical trial protocol template, `FDA-Clinical-Protocol-Template.md`. Its preface asks authors to include every part in the order given and to mark a part as not applicable when it does not apply to the trial.

The table of contents begins with an unnumbered Statement of Compliance. Numbered parts follow: 1 Protocol Summary, 2 Introduction, 3 Objectives and Endpoints, 4 Study Design, 5 Study Population, 6 Study Intervention, 7 Study Intervention Discontinuation and Participant Discontinuation/Withdrawal, 8 Study Assessments and Procedures, and 9 Statistical Considerations. Supporting Documentation and Operational Considerations (10) and References (11) close the list.

A reader first meets the Protocol Summary, which consists of a Synopsis, a Schema and the Schedule of Activities, abbreviated SoA. The Introduction then supplies the Study Rationale, the Background and a Risk/Benefit Assessment. That assessment has three subsections: known potential risks, known potential benefits, and an assessment of potential risks and benefits.

Section 7 deals with stopping and leaving. Its subsections are 7.1 Discontinuation of Study Intervention, 7.2 Participant Discontinuation/Withdrawal from the Study, and 7.3 Lost to Follow-Up. The term "study intervention" refers to the drug, biologic or device under study.

The statistical plan is set out in Section 9, which moves from 9.1 Statistical Hypotheses to 9.2 Sample Size Determination, 9.3 Populations for Analyses and 9.4 Statistical Analyses. Within 9.4, the General Approach comes first (9.4.1) and the Analysis of the Primary Efficacy Endpoint(s) comes second (9.4.2).